**What `clear_tool_uses_20250919` is for**

The strategy named `clear_tool_uses_20250919` removes tool results once a conversation's context passes a threshold that the developer configures. It belongs to context editing, in beta on the Claude API, and fits best in agentic workflows with heavy tool use. File contents, search results and similar outputs are no longer needed after Claude has processed them. A Python request can enable it by type alone, with other options left at their defaults:

```python
response = client.beta.messages.create(
    model="claude-opus-5-6",
    max_tokens=4096,
    messages=[{"role": "user", "content": "Search for recent developments in AI"}],
    tools=[{"type": "web_search_20250305", "name": "web_search"}],
    betas=["context-management-2025-06-27"],
    context_management={"edits": [{"type": "clear_tool_uses_20250919"}]},
)
```